A request for an MCP tunnel's connection token through Reveal Tunnel Token, the deprecated Claude Admin API endpoint at `/v1/organizations/tunnels/{tunnel_id}/reveal_token` that faces removal after its migration window, can fail with any of the general HTTP errors common to all methods. It can also fail with HTTP status 403 and a specific code in the response body. That code is read from `error.details.error_code`, and its value is `sandbox_egress_restricted`.